The scroll action in Claude's computer use tool, which gives Claude mouse and keyboard control of a desktop, takes a direction and an amount. Four directions are supported: up, down, left and right. Scrolling reliability is a known limitation, since the action doesn't take effect in some applications. In those cases a keyboard alternative such as Page Down can help.